**Could someone just list the DeepResearch Bench II results for Claude, top to bottom?**

**Answer:** These are Anthropic's November 3, 2026 mean scores on the 44 research tasks that every setting answered and the judge, Claude Opus 4.6, fully graded:

| Model | Effort | Score |
| --- | --- | --- |
| Claude Fable 5.1 | `high` | 62.5% |
| Claude Fable 5.1 | `medium` | 62.1% |
| Claude Fable 5.1 | `low` | 60.2% |
| Claude Opus 5.5 | `medium` | 59.6% |
| Claude Fable 5.2 | `high` | 57.7% |
| Claude Sonnet 5.5 | `high` | 57.2% |
| Claude Fable 5.2 | `medium` | 55.0% |
| Claude Fable 5.2 | `low` | 54.5% |

Fable 5.2 was tested before its release. The 44 tasks exclude those with stopped attempts, and the scores aren't comparable with the benchmark's leaderboard.